**Q: I'd like to reuse the agent code that ships alongside the Claude Agent SDK cookbook notebooks in a regular Python session. What makes the imports resolve?**

The directory you start Python from. In Anthropic's claude-cookbooks repository, the foundations recipes for the Claude Agent SDK have companion code in folders such as `research_agent/`, `chief_of_staff_agent/` and `observability_agent/`. To use that code outside the notebooks, run Python from the `claude_agent_sdk/` directory so that the companion packages resolve as imports. After cloning the repository, you get there with:

```bash
cd claude-cookbooks/claude_agent_sdk
```

This is the last setup step, and it is marked optional: it applies when you want the companion modules outside the notebooks.